Priya manages a platform team at a logistics company. After a quiet night she learns that an alert fired at 3 a.m. and nobody was woken, and she wants to know whether that was a deliberate call and where such calls are written down.

Her team runs Anthropic's On-Call Kit (anthropics/oncall-kit on GitHub), a reference implementation that puts Claude in a team's incident channel and is not maintained. The kit includes `templates/paging-log.md`, a template for a monthly paging log. Rule 3a of the kit's CLAUDE.md requires Claude to append an entry to this log on every paging decision, whether the outcome was to page a person or not to page. An alert that woke no one therefore still leaves an entry, and Priya can open `paging-log.md` to read the decision for the 3 a.m. alert.